# Lab Exercise: One Shell, Two Tools, Claude Platform on AWS

In this lab you point the `ant` CLI and a Python script at Claude Platform on AWS. That product is Anthropic-operated access to the Claude Developer Platform over AWS infrastructure: SigV4 handles authentication, AWS IAM governs access, and charges arrive through AWS Marketplace. You need AWS credentials and a Claude workspace ID.

**Part A: prepare the shell.**

```bash
export AWS_REGION="..."
export ANTHROPIC_AWS_WORKSPACE_ID="..."
ant auth status
```

The CLI has no client object to build. When both variables are set, `ant` commands go to Claude Platform on AWS, with `ant beta:worker` as the one exception. Do not skip the last line: `ant` does not throw when the workspace ID is missing, so `ant auth status` is how you confirm the setup.

**Part B: install the Python SDK with its AWS extra.**

```bash
pip install -U "anthropic[aws]"
```

**Part C: send a request.** Run this from the same shell, because `AnthropicAWS()` reads the region and workspace ID from the environment.

```python
from anthropic import AnthropicAWS

client = AnthropicAWS()
client.messages.create(
    model="claude-opus-5-6",
    max_tokens=1024,
    messages=[{"role": "user", "content": "Hello"}],
)
```

**Part D: compare with first-party code.** Place the script beside one that uses `Anthropic()`. Only the import and the constructor differ. After construction, the AWS client is used exactly like the first-party one: `client.messages.create(...)` takes the same arguments, beta calls such as `client.beta.sessions.*` are made the same way, and the model ID stays bare.